`claude_code_self_hosted_orchestrator_sessions_given_up_total{cause}` counts the times Anthropic gave up starting a runner for a session in a Claude Code self-hosted environment. The `cause` label takes one of three values: `lease_expiry`, `retries_exhausted`, or `hook_declined`. Aggregate it with `SUM` across instances of the orchestrator, the optional process that starts runners as sessions queue. The series requires Claude Code v2.1.328 or later, and self-hosted environments are in public beta on Team and Enterprise plans.